An approval arrived on Monday, and by Wednesday Tomás, who manages engineering at a logistics company, was puzzled that nobody on his team could use what the company had applied for. He had assumed that approval switched it on for everyone.

Approval for an Anthropic verification program is only the first half of the process. Once an organization has applied and been approved, Anthropic issues a "program" to the organization as a whole. Before anyone can use it, the program must be assigned to a group of people within that organization. In the Claude Console, that group is a workspace: a program applies to workspaces either automatically, as the Cyber Verification Program does when a workspace meets its requirements, or by assignment. An organization Admin at Tomás's company can see which kind it is under Organization settings > Programs.